**Worked Example: A Primary Care Note and the ICD-10-CM Coding Skill**

The ICD-10-CM Coding Skill in the Claude for Healthcare plugin takes a visit note, encounter summary or discharge note and returns the diagnosis codes that a coder would submit on that encounter's claim. It does so through claim selection, documented specificity and verified lookup. A primary care visit falls within the outpatient coding that the skill was written for and validated on, together with ambulatory follow-ups and minor injury visits.

Suppose a hypothetical primary care note contains the following items.

| Item in the note | Treatment under the skill's rules |
|---|---|
| The reason for the visit | On the claim |
| A second condition managed at this visit | On the claim |
| A condition mentioned only as history | Left off |
| A diagnosis that the clinician is uncertain about | Left off |
| A symptom already explained by a coded diagnosis | Left off |

Claim selection leaves two items. Documented specificity then sets how detailed their codes are. If the clinician named a subtype for the first, it receives a specific code. If the second was written with no subtype, it receives an unspecified code. A lab value or imaging result that hints at a complication does not alone lead the skill to code one. Verified lookup then confirms each code.

An inpatient note raising POA indicators or DRG considerations would fall outside what the skill specifically covers, as would specialties with heavy 7th-character logic, such as obstetrics or poisonings/adverse effects. In every case the skill does not replace certified coder review.